Gareth, a freelance developer helping a retailer, is writing a reminder job that flags Claude keys nearing their end date. He assumed the dates would arrive as numbers, and he needs to confirm the format before writing the comparison.

The job uses Retrieve API Key from Anthropic's Admin API, `GET /v1/organizations/api_keys/{api_key_id}`, authenticated with an Admin API key. In the example `APIKey` object that the endpoint returns, both date fields are timestamp strings:

```json
{
  "created_at": "2024-10-30T23:58:27.427722Z",
  "expires_at": "2024-10-30T23:58:27.427722Z"
}
```

Each example value has a date, a `T`, a time with six fractional digits on the seconds, and a trailing `Z`. Gareth parses `expires_at` from that string form into a date value before comparing it with the current time, and he handles `created_at` the same way to show a key's age.